**Q: Long-running agent on the Claude API, and we need to keep history under control with compaction. If message threads rule out something we depend on, how do we choose?**

Measure them as competing options. Message threads, which let later calls send only new messages, are aimed at the same long conversations as compaction (summarizing history on the server) and context editing (clearing older content on the server). Where a thread excludes a technique your workload needs, build one version with the thread and one with that technique, and compare the two.

If the threaded version uses a substitute for the excluded technique, the substitute changes what the model reads. Timing alone won't reveal whether the agent lost track of earlier details, so check recall on your eval again for that version.